# How to Check Gene Overlap and Prediction Confidence in scANVI Label Transfer

Label transfer, also called reference mapping, uses a model trained on annotated reference data to predict cell types in new, unannotated query data. The scvi-tools skill in Anthropic's bio-research plugin covers this with scANVI in `label_transfer.md`. That file has a troubleshooting table for four issues: many low-confidence predictions, wrong predictions, gene mismatch, and all cells receiving the same prediction. Two of the four connect to checks in the workflow's own code.

**Before mapping, compare the genes.** The query must use the same genes as the reference. This code counts the gene names that the reference (`adata_ref`) and the query (`adata_query`) share:

```python
common_genes = adata_ref.var_names.intersection(adata_query.var_names)
print(f"Common genes: {len(common_genes)}")
```

If the datasets show a gene mismatch, the troubleshooting table names different gene naming as the cause. Its solution is to convert the gene IDs.

**After mapping, split cells by confidence.** The trained query model `scanvi_query` returns soft predictions, and the highest value for each cell becomes its prediction score. The quality-control example filters at 0.7:

```python
soft = scanvi_query.predict(soft=True)
adata_query.obs["prediction_score"] = soft.max(axis=1)

confidence_threshold = 0.7

high_conf = adata_query[adata_query.obs['prediction_score'] >= confidence_threshold].copy()
low_conf = adata_query[adata_query.obs['prediction_score'] < confidence_threshold].copy()
```

When many cells fall into the low-confidence group, `label_transfer.md` attributes the result to novel cell types in the query. The recommended step is to annotate those low-confidence cells manually.